**Q: With a tight deadline, I assume the smart move is to start drafting right away and sort out eligibility later. Does Anthropic's grant-rfp-writer skill agree?**

It does not. The gotchas file for grant-rfp-writer, a skill in Anthropic's small-business plugin, calls drafting before the go/no-go "the most expensive failure in the whole skill." The go/no-go is the decision on whether to bid at all. When drafting comes first, an evening, often several, goes into a response the organization was never eligible for, and it comes from a person who has very few evenings to spare. The rejection then arrives without the proposal ever being scored. In the file's illustrative case, catching the disqualifier takes ninety seconds and leaves the evening free for a bid that can be won.